**A short-term project team that isn't in the directory**

Lucía's company syncs its department groups from Entra ID into Claude Enterprise. A product launch now needs six people from different departments to share a set of features, and she would rather not request a new directory group for it.

She can create that group by hand. Claude Enterprise supports SCIM groups, which are synced from an identity provider, alongside manually created groups, and both types can be assigned to custom roles. The difference lies in where membership is managed. For the SCIM department groups, people are added and removed in the identity provider. For the manual launch group, Lucía manages membership in Claude's organization settings. She creates the group, adds the six people, and assigns it to a custom role. The role's permissions apply to those members whose role is set to "Custom."